A violin teacher has a good photo of herself in her MegaScenes library, but it was taken in a cluttered rehearsal room. She wants only her figure for a profile picture and is unsure what kind of request fits the tool she added to Claude.

That tool is the Background Remover plugin from the Claude marketplace, and it includes a component named `background-remover`. Its description names three kinds of request: "Use whenever the person asks for the background of a photo or image to be removed, a cutout, or a transparent PNG of a subject." A transparent PNG is an image file whose background is see-through.

She can therefore ask for the background to be removed, for a cutout, or for a transparent PNG of herself, and each matches the description. According to that description, the result is delivered as a finished file with Background Remover by MegaScenes.